When the clocks behind a plant's records cannot be shown to line up, Claude is told not to correlate them and instead to say which conclusions still hold without that alignment. Checking the clocks comes first, ahead of placing prior tickets, inspection data and production history on a single zone-aware timeline. This rule governs the fourth step of the `inspection-to-capa` skill in the Claude for Manufacturing plugin.